`restart: always` on a Docker or Docker Compose container running a Claude Code self-hosted runner makes Docker wait longer before each restart of a container that keeps exiting, up to a ceiling. This command reads how many times Docker has restarted the container; replace `<container>` with its name:

```bash
docker inspect --format '{{.RestartCount}}' <container>
```

A number that keeps climbing means Docker keeps restarting the runner. Self-hosted environments are in public beta on Team and Enterprise plans.